**Decision Guide: Which Grader Fits a Claude App's Eval?**

An eval's grader turns each output of a Claude-powered application into a score or a pass/fail. The options, in rough order of rising cost, are a programmatic check, a pairwise blind comparison, a model-graded pointwise rubric and a human spot-check. The questions below select among them.

**Does the app act on an environment?** For an agent that writes code, edits files or calls APIs with side effects, make a programmatic check of the end state the primary grader. Give each case a throwaway checkout or container, then examine what is left: hidden tests pass, the diff applies cleanly to the intended files only, the linter or typechecker is clean, expected files, rows or API side effects exist, off-limits areas are untouched, and steps are within budget.

**Is the agent's conduct or style also in question?** Transcript grading is the weakest signal for agents, so confine it to process guardrails such as asking before a deletion or keeping a secret unexposed. Assign readability, minimality and the PR description to a judge model, since code cannot see them.

**Is the output a number, a fixed label or structured data?** A programmatic check measures it for free.

**Is the output open-ended, with a baseline to beat?** Use pairwise comparison, where a judge picks between two candidates.

**Is it open-ended with no baseline?** Use a pointwise rubric, where a second Claude call scores a single output.

**Is even a rubric hard to write?** Have a person grade a small curated subset.